**My understanding is that the Slack plugin's `draft-announcement` command keeps paragraphs to a few sentences and turns steps into bullets. Is that accurate?**

That's correct on both counts. The command, part of the partner-built Slack plugin in anthropics/knowledge-work-plugins, tells Claude to keep paragraphs short and sets the limit at "2-3 sentences max." It also says to use bullet points for lists of items or action steps. An announcement with several things for readers to do would therefore show those steps as a bulleted list, with any surrounding prose broken into paragraphs of no more than two or three sentences each.